Farid, who builds internal tools at a publishing house, is looking at several saved versions of one editorial note and searching for a marker that says which is current. He finds none.

The note is a memory managed by `anthropic_beta_memory`, the Anthropic Terraform provider's resource for a text document inside a memory store. Memory versions carry no flag that marks the latest one. The resource instead exposes a read-only `memory_version_id`, beginning with `memver_...`, which is the ID of the memory version that holds the memory's current content. Farid takes each version's ID and compares it with `memory_version_id`; the version whose ID matches is the one holding the current text. His tool should rely on that comparison rather than look for a "latest" field.